# Troubleshooting List User Activity: counts that disagree

These entries concern the List User Activity endpoint of the Claude Enterprise Analytics API.

**A user's chat `message_count` is larger with `project_id` than without it.**
This can be correct. On November 23, 2026, Anthropic announced a fix, due November 24, for undercounted project activity. The related Get Chat Project Usage endpoint had omitted some project chat messages, including ones sent after a chat moved into a Cowork cloud session (a sandbox where Claude runs code). The fix was to count most of them, raising `message_count`, `distinct_conversation_count` and `distinct_user_count` there and possibly adding projects. List User Activity changed the same way under the `project_id` filter. With no filter, some of those messages are counted in `chat_cowork_unified_metrics.sessions.message_count`, which explains the gap.

**A filtered query lists more users or later dates than before.**
The same fix is responsible. With `project_id`, more users can appear, `last_activity_date` can move later, and `message_count` and `distinct_conversation_count` can grow. The project fix covered data from November 20, 2026 (UTC) onward and left earlier days as they were.

**`web_search_count` differs from a saved export.**
A fix that went live on November 23, 2026, made the top-level field include search tools it had previously ignored in chats. The extra searches come mainly from Chat and Cowork unified. It applied to November 17, 2026 (UTC) and later, without recounting prior days.

**What to do.** Pull the affected dates again, since stored counts for days inside either window can have changed.